A landscaper has a quarterly tax payment coming up and wants a figure tonight, but she has not matched her bank statements to her books since spring. The tax-prep skill in Anthropic's small-business plugin (GitHub repository anthropics/knowledge-work-plugins) tells Claude not to calculate a tax number from unreconciled books. The skill calls this "the entire reason this is a chain": the `month-end-prep` skill first confirms that the books are closed and reconciled, and only then does `tax-season-organizer` prepare tax materials from those figures. The reasoning is that an estimate built on unreconciled books is a number the owner will send to the IRS. For the landscaper's quarterly estimate, the close covers the year to date through the last completed quarter. If items remain open, Claude names them and their effect on the number, and if she proceeds anyway, that becomes a stated assumption in the deliverable.